If you would rather type than click through a menu, the Claude Code VS Code extension lets you start a bug report from the keyboard and prefill it in the same step. Enter a command in the prompt box with a short description of the problem, and the report opens with that description already filled in. The description can be left out. The two commands that do this are `/feedback` and `/bug`, available with Claude Code v2.1.229 or later, unless feedback is disabled by policy or environment settings.